**Working with authorization servers that lack Client ID Metadata Documents**

Some authorization servers do not support OAuth Client ID Metadata Documents, the client registration mechanism that Model Context Protocol (MCP) version 2026-07-28 lists at the SHOULD level. For backwards compatibility with those servers, MCP keeps another protocol available as a MAY for both clients and authorization servers, while marking it deprecated. That protocol is RFC 7591, OAuth 2.0 Dynamic Client Registration.